A pest control operator does not want a spreadsheet or a statistics lecture. He wants a few plain lines that tell him who to chase and who to skip.

The lead-finder skill in Anthropic's Small Business plugin ends its method by stating the Ideal Customer Profile, the description of a business's best customers, in the owner's language. It has two parts:

```
Best customers look like:
  <industry or trade>, <size band>, <geography>
  usually found via <channel>
  first purchase is typically <product or service>

Worst customers look like:
  <the counter-pattern, when it's clear>
```

The first part covers trade, size band, geography, the channel such customers usually come through and their typical first purchase. The second gives the counter-pattern, meaning what the weakest customers share, when that is clear. The skill's guide says the counter-pattern matters as much as the pattern.